A small Python package converts furniture-assembly manuals into simpler steps with Claude, and several retailers import it into their own programs. Its author is adding support for the `anthropic` Python SDK 1.x and is tempted to drop a global redirect into the package's `__init__.py` to save time.

That redirect, `httpx2.alias_httpx()`, does not belong there. It changes how `httpx` and `httpcore` resolve for the entire process, so it would also alter each retailer's own code. It is for applications only, and a library must never add it to its import path on its users' behalf.

The library edits its imports instead. SDK 1.x uses `httpx2`, the maintained fork of `httpx`, so a module that uses `httpx` only for the SDK changes one line:

```python
import httpx2 as httpx
```

A module that also calls other services imports both packages and switches only the SDK-bound objects to `httpx2`.